**Policy JSON for allowing only listed Claude workspaces**

Allowing Anthropic's role to encrypt and decrypt with an AWS KMS customer-managed encryption key (CMEK), while shutting out Claude Platform workspaces that aren't listed, is expressed through two conditions. One checks the organization ID and the other checks compartment IDs, which identify workspaces. Both placeholders must be filled in with your own values. The statement's `Sid` is `AllowAnthropicCMEKCrypto`:

```json
{
  "Sid": "AllowAnthropicCMEKCrypto",
  "Effect": "Allow",
  "Principal": {
    "AWS": "arn:aws:iam::915198916910:role/anthropic-cmek-client-us"
  },
  "Action": ["kms:Encrypt", "kms:Decrypt"],
  "Resource": "*",
  "Condition": {
    "StringEquals": {
      "kms:EncryptionContext:anthropic:org_uuid": ["<ORGANIZATION_UUID>"]
    },
    "StringEqualsIfExists": {
      "kms:EncryptionContext:anthropic:compartment_uuid": ["<COMPARTMENT_UUID>"]
    }
  }
}
```